**Q: There are too many groups on screen in my Claude Science animation. Should I ask Claude to redo it with fewer?**

There's no need to regenerate it. Use the legend, the list of names that labels the parts of the visualization. In a Claude Science animation or interactive visualization in Claude, selecting a name in the legend hides that part or shows it. To concentrate on one group, hide the others by selecting their names, then select those names again when you want them back.

This works in the interactive viewer, so have the chat open on a computer and select the result in Claude's answer.